**Q: If I fix a wrong fact in Dazzer, doesn't the fix just get added as a second entry next to the old one?**

No. Under the Dazzer plugin's saving-and-correcting skill, a correction "replaces rather than duplicates". Dazzer, listed in the Claude plugin marketplace, is a memory that you and your team's AI tools read from and save to, and this skill describes how a record in it is saved and changed. Its rules are one live answer per claim, corrections that replace the earlier version, and subjects that only gather. The skill also says what accompanies a saved fact: every fact carries a quoted source and its connections.